**Q: Writing hook callbacks for the Python Claude Agent SDK, and I keep guessing which keys the input has. Are there types for it?**

There are. Claude Agent SDK for Python 0.1.3 added strongly typed hook inputs, built with Python's TypedDict. They include `PreToolUseHookInput`, `PostToolUseHookInput` and `UserPromptSubmitHookInput`, among others. A hook input is the data that the SDK passes to your hook callback, and from 0.1.3 callbacks received it as fully typed parameters. The change was made for better IDE autocomplete and type safety. Annotate each callback's input with the matching type so your editor can suggest the available keys, and make sure you are on 0.1.3 or later.